**Where the saved Remote Control spawn mode comes from**

The saved spawn mode of a Claude Code Remote Control project records a choice you made in your own terminal. There are two sources. One is your answer when `claude remote-control` asked `Spawn mode for this project:`, where `1` means `same-dir` and `2` means `worktree`. The other is the `w` key: if you pressed it while the server ran, Claude Code kept the mode you switched to. That second source applies even when the run was started with `--spawn same-dir` or `--spawn worktree`.